**What decides which tools the commerce-agents reference agents get? And is web search on?**

The config decides. In the reference shopping and merchant agents of anthropics/commerce-agents, the tool list is a function of the config. Web search is off by default, and the `enable_web_search` setting is what adds that tool. Two further controls apply depending on how the agent runs: the SDK runtimes allow-list the registered tool names, and the manifests enable tools one by one. The commerce-trust-safety skill files this rule under the heading "Refuse in the result, and keep the surface fixed".